The use-case-triage skill in the ai-governance-legal plugin, part of Anthropic's claude-for-legal repository, defines two cross-plugin handoffs: one to privacy for use cases involving personal data, and one to product counsel for new product features involving AI. It limits when Claude should raise them. The instruction reads: "Only flag handoffs that are actually relevant. Don't append both as boilerplate to every triage." Each handoff therefore belongs in a triage output only when its condition applies to the use case being classified.